**Q: I'm parsing the markdown table from `/context` by hand in my TypeScript Agent SDK app. Surely there's structured data somewhere?**

There is, on Agent SDK v0.3.232 or later. When you send `/context` as a prompt, Claude Code delivers the report as an assistant message whose `message.content` holds the markdown table, and it attaches `context_usage` to that same message. The field is a structured copy of the report, typed as `SDKContextUsage`.

Claude Code doesn't set `context_usage` on any other assistant message, and earlier versions deliver the table without it. Keep your markdown path as a fallback:

```typescript
function readContextReport(msg: SDKAssistantMessage) {
  return msg.context_usage ?? msg.message.content;
}
```